**Q: We detached a Claude Tag Bundle from a Slack channel last week, attached it again today, and got the same target ID back. I expected a fresh one. Did the detach not go through?**

The repeated ID is expected and isn't evidence that the detach failed. In the beta Claude Tag API, a Bundle Target (one Bundle attached to one Slack channel or workspace) has an `id` that starts with `btgt_`, and the same Bundle and target always give the same `id`, also after a detach and a new attach. No two Bundle Targets share an `id`, so it works as a stable key for that pairing. The value is opaque: store it and compare it, but don't parse it for meaning.